The developer of a wedding seating planner on Claude Mythos 5.2 updates the guest count inside the system prompt whenever an RSVP arrives. She budgeted for it as a small inefficiency: the start of the request differs, so a cached copy goes unused.

That accounts for prompt caching alone. Claude Mythos 5.2 has preserved thinking, and the Claude API runs a prefix check whenever thinking blocks are sent back to it. The check resembles prompt caching in that it concerns the content at the front of the request, namely `system`, `tools`, and earlier messages. The consequence of a change is heavier, though. For caching, a changed prefix merely misses the cache. For the prefix check, the change makes the thinking after it invalid, and the request can fail. Her planner should keep `system` fixed for the conversation and report each new guest count in a message appended at the end.